**Q: I run a text adventure game with Claude as the narrator, and dedicated players nearly fill the context window most evenings. Which feature should I look at first?**

Server-side compaction. It is meant for conversations on the Claude API that regularly approach the context window limit, and it is the primary context management strategy for long-running conversations. Compaction summarizes the earlier parts of the story automatically on the server, which lets play continue past the limit. Check two conditions before adopting it. The feature is in beta, and it is available for Claude 4.6 and later models and Claude Mythos Preview, so your narrator has to run on one of those. For more specialized needs, context editing offers additional strategies.